Claude understands a desired output more clearly when it has domain-specific vocabulary, quality standards and concrete examples to draw on. A person working in fintech might want leading financial design exemplars on hand, and someone building dashboards might want techniques for chart styling, dashboard layouts and more compelling presentation of numbers. Either person can ask Claude to add that material to an existing Claude Skill, for instance to a design Skill's technique catalog or reference library.